**Doesn't the code-modernization plugin's progress pane need a parser for my language to draw its code map?**

It doesn't, because the live progress pane of this Claude Code plugin reads no programming language itself. After `/code-modernization:modernize-map` has run, the map comes from `topology.json`. Until then the pane reads the map off the legacy tree, and the tile unit depends on what the tree holds:

- One tile per build module where there are build files (Maven, Gradle, npm, .NET projects, Go, Cargo, Python packages, Composer and more).
- One tile per source file for a tree without build files.
- One tile per directory for a tree too big for per-file tiles.